**Q: I insert a system message right after tool results, and Opus 5.6 acts as if it isn't there. Fix?**

Open that system message with an introductory line. This is Anthropic's recommended pattern for the case where Claude Opus 5.6 ignores a system message that follows tool results in a Claude API conversation.

In practice, don't start the message directly with the instruction. Write an introductory line first, then the instruction you want followed. The change belongs in the system message that comes after the tool results. Leave the conversation's original system prompt unedited, since changing it mid-conversation can fail the prefix check and return a 400 error.